**Briefing for an executive sponsor: who leads the change**

*Position.* Anthropic's Enterprise AI Transformation Guide maintains that technical solutions alone cannot drive an AI transformation. People and processes must change along with the technology, and companies that treat change management as an afterthought often struggle with adoption.

*What leaders must understand.* Executive alignment is described as critical. On the opportunity side, the guide cites PwC for the potential of 20-30% gains in productivity, speed to market and revenue. On the challenge side, it lists substantial upfront investments, cultural resistance and organizational change barriers. Alignment runs past the initial approval and includes ongoing support when implementation gets difficult.

*The steering committee.* Change management begins, in the guide's account, with a committee that represents critical business functions and decision-making authority. It should include:

- the CEO or another C-suite sponsor, who can remove organizational obstacles;
- functional leaders, who understand operational realities;
- technology executives, who grasp implementation requirements;
- finance representatives, who track ROI and manage budgets;
- legal or compliance leaders, who can establish governance frameworks.

*The champions.* Alongside the committee, the guide recommends identifying and empowering change champions at every organizational level. Four kinds of people belong among them: respected managers who influence their peers, technical experts who know both legacy systems and AI capabilities, early adopters who are enthusiastic about innovation, and skeptics whose questions reveal legitimate implementation concerns.

*What champions should receive.* The guide asks companies to give them additional training, direct access to leadership, and recognition that raises their status and makes their advocacy visible across the organization.